**Which of my tools can Claude Tag reach when I ask it something in a channel?**

Anything you have connected to your Claude account, through the personal connectors feature that Anthropic announced for Claude Tag on September 24, 2026. Anthropic's examples are your calendar, your drive, your assigned accounts on the CRM and your staging deploys. The company states the rule this way: "If you have connected it to your Claude account, you can access it in the channel." That access applies to requests you make yourself in the Slack channel, and other members can't use your connectors.